Personal connectors in Claude Tag, Anthropic's beta product that adds Claude to Slack channels, give admins three governance options. An admin can provide access to a shared set of tools under an agent identity. An admin can instead have channel members use only personal connectors, the tools linked to each member's own Claude account, which relies on existing role-based access. The third option is to decide tool by tool.